Helping users grasp complex data, and act on findings that would otherwise need specialized analysts, is the purpose of presenting one analysis in several forms. Written analysis, data visualizations and interactive presentations made with React components all arrive simultaneously. According to Anthropic's case study, Claude enables this three-format output in the analytics agents that Triple Whale builds for brands.